Still on Claude Sonnet 4.6, a pottery marketplace's seller assistant builds shop pages, calls inventory tools and reads product photos. Its developer wants to know which newer prompting guide speaks to which job.

Each Sonnet guide has its own focus:

- **Claude Sonnet 5**, compared with Claude Sonnet 4.6: response length, tool use triggering, literal instruction following, and design and frontend defaults, among other topics.
- **Claude Sonnet 5.5**, compared with Claude Sonnet 5: areas such as initiative and scope, running without up-front thinking, JSON output on reasoning tasks, tool use in chat, tool-call handling and complex visual inputs.
- **Claude Sonnet 5.6**: topics including reducing thinking, unrequested changes, research and long agent tasks, computer use, progress updates and reports, system prompt rules and formatting instructions.

Shop pages point to the Sonnet 5 design topic, and photos to Sonnet 5.5. The guide for the chosen model comes first.